A consultant advising an awards program is asked whether one AI tool can help both with finding good people and with judging those who apply. Brian Impact Foundation offers an example. Its platform BEES, short for Benevolence Enhancing Expert System, runs on Claude, and the foundation's team uses it for two use cases. The first is identifying prospective fellowship candidates. The second is reviewing fellowship applications. Anthropic's case study describes a custom web app that serves reviewers in both cases, presenting information about either a prospective candidate or an applicant.